The ThunderPhone connector gives a Claude user two ways to obtain phone numbers on ThunderPhone, a voice AI platform for phone agents. The first is to search for numbers and provision them from Claude. The second is to bring existing SIP/VoIP numbers, which are numbers that carry calls over internet telephony and that the user already owns.